A site reliability engineer reviews an alert from an overnight job that removes credentials from Claude Tag Bundles. The job crashed on HTTP 409, a status its author never planned for, having handled only 400 and 403.

Status 409 is a listed outcome of the Claude API's beta Delete Bundle Credential endpoint (`DELETE /v1/organizations/claude_tag/bundles/{bundle_id}/credentials/{credential_id}`). The endpoint-specific code that comes with it is `slack_channel_set_up_settings_conflict`, and it is the only one of the endpoint's own codes with that status. Like the others, it appears as the value of `error.details.error_code` in the response body.

She adds a branch for 409 that reads that field and logs the code next to the Bundle's `capp_` identifier and the credential's `apc_` identifier. The job counts a credential as deleted only on an HTTP 200 response whose `type` is `"bundle_credential_deleted"`.